**Q: Found the culprit: a dynamic value inside my Claude API prompt prefix that kills caching. What are my options now?**

What you found is a silent invalidator, meaning content that changes the prefix bytes and causes cache misses without raising an error. There are three remedies:

1. **Move it.** Place the dynamic piece after the last `cache_control` breakpoint, the marker that ends the cached portion, so the bytes before it stay identical. This suits a current date that Claude really needs.
2. **Make it deterministic.** If the content is stable but its rendering isn't, fix the rendering, such as adding `sort_keys=True` to `json.dumps` in Python.
3. **Delete it.** If the piece isn't load-bearing, like a random ID that nothing depends on, remove it from the prompt.